**Q: A teammate sent me the Claude Opus 5.5 "system card" when I asked what instructions the model gets on claude.ai. She says system card and system prompt are two names for one thing. Is she right?**

No. They are two separate documents with different content and different addresses.

- **System prompt page:** shows the prompt that Claude Opus 5.5 uses on claude.ai and the Claude apps. It is part of the Claude Platform release notes, at https://platform.claude.com/docs/en/release-notes/system-prompts/claude-opus-5-5.
- **System card:** covers the safety evaluations and deployment decisions for Claude Opus 5.5. It is at https://www.anthropic.com/claude-opus-5-5-system-card.

Your question is about the instructions used on claude.ai, so you need the system prompt page. The document your teammate sent is the right one when someone asks how Claude Opus 5.5 was evaluated for safety.